A facilities planner asks the help desk where the spreadsheet Claude produced for him last month ended up, and whether it will still be there next quarter. His organization has the HIPAA configuration applied.

Each Cowork (local mode) task, run locally in Claude Desktop, has its own folder inside `local-agent-mode-sessions` in the Claude Desktop data folder (`~/Library/Application Support/Claude` on macOS). That folder holds the task's transcript, uploaded files, and outputs.

With the HIPAA configuration applied, Claude Desktop deletes task folders automatically once the task has been inactive for longer than `cleanupPeriodDays`, a Claude Code setting that defaults to 30 days. Starred and archived tasks are deleted too, and running or opening a task counts as activity. The one exception is task folders for background sessions that Dispatch created, which stay until someone deletes them. The planner should copy out anything he needs.